**What fields belong in a base64 image source?**

*Python SDK, Messages API. Got my encoded string. Is `data` alone enough, and where does it go?*

A base64 source has `"type": "base64"` plus two fields: `media_type`, which names the image format, and `data`, which holds the encoded string. That source object sits inside an `image` content block in the user message. Here is a complete call with the Anthropic Python SDK, using a tiny PNG:

```python
import anthropic

image_data = "iVBORw0KGgoAAAANSUhEUgAAAAEAAAABCAIAAACQd1PeAAAADElEQVR4nGP4z8AAAAMBAQDJ/pLvAAAAAElFTkSuQmCC"

client = anthropic.Anthropic()
message = client.messages.create(
    model="claude-opus-5-6",
    max_tokens=1024,
    messages=[{
        "role": "user",
        "content": [
            {
                "type": "image",
                "source": {
                    "type": "base64",
                    "media_type": "image/png",
                    "data": image_data,
                },
            },
            {"type": "text", "text": "Describe this image."},
        ],
    }],
)
print(message)
```

The text block after the image carries your question to `claude-opus-5-6`. Replace `image_data` with your own string.